Yesterday Tomás, a restaurant manager, spent an hour filling a supply order with an AI assistant connected to his vendor's Model Context Protocol (MCP) server. Today he opened a new chat and the order was nowhere to be found. His workaround has been retyping the items, both for himself and for the chef who reviews them.

SEP-2567 (Final, created 2026-03-11) explains the cause when a server keeps the cart in the MCP session: that state is not addressable from outside the session that created it, so a cart made in one chat is invisible to another. Nothing exists to refer to it by.

The remedy lies with the vendor, whose server can return an explicit identifier such as `basket_id` when the cart is created. That ID can be passed into a new conversation to resume work, handed to a different agent, or shared with a colleague. Authorization is still checked on every call.